**Listing the connectors that a local session called**

A script that lists connector (MCP server) calls from Claude Enterprise local session transcripts, fetched through the Compliance API, has to look in a different place depending on the product. For Claude Science it must parse each `repl` block's `input` string and search the code, because connectors are invoked from that code rather than as separately named tools; a call looks like `host.mcp("<server>", "<tool>", ...)`. For Cowork and Claude Code the check is simpler: each connector tool is called under its own name, so the `tool_use` block's `name` follows the pattern `mcp__<server>__<tool>`.